An event-ticketing assistant normally reaches the venue's seating system through an MCP server. That system is down for maintenance tonight, so the developer tries to start a run with the server list emptied and gets a 400 error.

Claude Managed Agents (beta) rejects the request because of a leftover reference. An `agent_with_overrides` object changes an agent's configuration for one session, and any field it omits is inherited. The inherited `tools` still contains an `mcp_toolset` entry pointing at one of the agent's servers, and `mcp_servers` cannot be cleared while that is so.

The fix goes in the same create request. Override `tools` with a list that leaves out those `mcp_toolset` entries, and set `mcp_servers` to `null` or an empty array. The `tools` override replaces the agent's list in full, so it has to name every other tool that tonight's session should keep.